**`closed`: the egress value that takes sandboxes offline**

`closed` is one of three values for `egress.mode` in `cma-values.yaml`, the values file of the sandbox Helm chart for self-hosted Claude Managed Agents on Kubernetes. It blocks internet access for the sandbox pods where agents run their shell and file tools. The block has gaps. Code in a sandbox that carries its own key or token for your server can store data on that server, which is one way data still gets out. The documentation in your release's archive describes the mode's other limits, and you should review them before agents do real work.

```yaml
egress:
  mode: closed
```